**`updated_fields` in the Claude Tag event `ccr_agent_updated`**

`ccr_agent_updated` is the Activity Feed event for a setting change on a Slack channel or workspace in Claude Tag, whose API is in beta for Claude Enterprise organizations only. Its `updated_fields` list uses the feed's own names for settings:

| Setting | Feed name |
| --- | --- |
| `enabled` | `slackbot_version` |
| `instructions` | `system_prompt_addendum` |
| `model` | `default_model` |
| `environment_id` | `default_environment_id` |
| `guest_policy` | `guest_policy` |
| `reply_mode` | `self_sleep` and `wake_level` |

Both `reply_mode` names are listed on every change to that setting. The feed records the event while the Compliance API is on for the organization.